**Two reasons for a workspace error in Anthropic Terraform runs**

A workspace-related stop in the Anthropic Terraform provider on the Claude API can have either of two causes. Usually the credential acts in one workspace while the provider block expects another; the credential makes the choice, and the block merely checks it. The second cause is specific to personal or service account keys scoped to the organization. Such a key does follow the block's choice of workspace, and the provider stops if the key is unable to use it. Both errors trace back to one optional argument:

```hcl
workspace_id = "wrkspc_00000000000000000000000"
```